**Q: Our legal drafts all carry a privilege header. The DMCA notice that Claude drafts should keep it too when we send it, shouldn't it?**

No. According to the `/ip-legal:takedown` skill in the ip-legal plugin of Anthropic's anthropics/claude-for-legal repository, an outgoing notice or counter-notice must not include the `PRIVILEGED & CONFIDENTIAL — ATTORNEY WORK PRODUCT` header. The document goes to the service provider's designated agent, and the skill's reasoning is that the notice is not privileged: it is a statement made in a statutory process. The rule covers the external deliverables of `--send` and `--counter` modes. Internal drafts, pre-send briefs, fair-use analyses and triage memos keep the header, following the `## Outputs` section of the plugin config.